Memory import and export in Claude move a person's memory between Claude and other AI providers, in both directions. Import brings memories stored by another AI provider into Claude. Export takes Claude's memory out, either as a backup or for migration to a different service. Imports work on the web and Claude Desktop for Free, Pro, Max, Ultra, Team, and Enterprise plans, except Enterprise organizations on the legacy memory experience. They are experimental, so Claude may not always incorporate imported memories successfully.